An operator at an e-learning company added `mcp.example.com:443` and `login.example.com:443` to the settings file of a self-hosted Claude Managed Agents server, so that a grading assistant could get OAuth tokens through workload authorization grants (beta). After a restart, the allowed host list in the log didn't match her file.

One thing to check is the environment. When the `CMA_MCP__ALLOWED_HOSTNAMES` variable is set, it overrides the allowed hostnames in the settings file. This holds even when its value is empty, so a blank variable left in a deployment template still wins over `mcp.allowed_hostnames`.

If the variable is set, she changes it too, so that it covers the host and port of the MCP server, the authorization server and its token endpoint. She then restarts the servers and confirms that each one logs the `mcp.allowed_hostnames` list she intended.